A night-shift supervisor worries that his crew's output will be flagged as a repeat. His shift finished a job the day crew started, so the same work order number shows up on two rows.

Under the data-consolidate skill in the Claude for Manufacturing plugin, those rows are fine. The skill detects a duplicate key (Class 8) when a key appears more than once where it should be unique, and "unique" means unique at the tab's grain, as set by the contract. The grain is the combination of fields that identifies one row.

On the `production_output` tab, the grain is production work order, shift and production day. The same work order on two shifts is therefore two legitimate rows, not a duplicate. Rows collide only when all three fields match.